To search Upwork from Claude, there are tools named for three targets. Freelancers go with `upwork__find_freelancers`, jobs go with `upwork__find_jobs`, and saved jobs go with `upwork__find_saved_jobs`. The shared opening `upwork__` is the naming prefix on the tools of the Upwork plugin, which is listed in the Claude marketplace on claude.com.